A 400 error from a memory store request in Claude Managed Agents can come from sending one beta header too many. On the Claude API, Claude Platform on AWS, and Claude Models on Google Cloud (Anthropic managed), a call to memory stores (the beta feature for cross-session agent memory) is rejected with that status when it carries this pair:

```
managed-agents-2026-04-01
agent-memory-2026-07-22
```

Dropping the first value and keeping only `agent-memory-2026-07-22` removes the conflict. Session endpoints continue to use `managed-agents-2026-04-01`.